**Chat reply versus printed care sheet**

An aquarium-supply store builds an assistant that reads fishkeeping articles through Claude's web fetch tool. In chat, shoppers see the answer exactly as the API returned it. At checkout, the store also prints a care sheet that mixes edited parts of those answers with staff tips. The developer wonders where article credits belong.

The two displays are treated differently. When API outputs are shown directly to end users, as in the chat, citations to the original source should be included. When outputs are modified first, including by reprocessing them or combining them with the developer's own material, citations should be displayed as appropriate based on consultation with the developer's legal team. The care sheet is that second case.

Web fetch citations are disabled by default, so the tool definition needs `"citations": {"enabled": true}`.